Why are there still no servers after a restore? If self-hosted Claude Managed Agents autoscales its servers on Kubernetes and you stopped them, whether to restore, upgrade or roll back, the normal server command leaves the replica count at zero. Switch autoscaling off for one run and request two replicas by adding the following to the server's `helm upgrade`:

```bash
--set server.autoscaling.enabled=false --set server.replicas=2
```

A failed attempt is retried with the same additions. A second, plain `helm upgrade`, issued once the servers are ready, re-enables autoscaling.